**Q: Am I right that Claude Cowork and Claude Code have the same models behind them, and only the workspace differs?**

A: You are. As Anthropic's growth marketing lead Austin Lau explained in a June 3, 2026 article, the same Claude models power chat, Claude Cowork, Claude Code, Claude Design and every other place Claude appears. These are separate workspaces that you use for different types of work, with the same models running inside all of them. The link between the two you named goes a step further: Claude Cowork and Claude Code run on the same engine under the hood, something Lau said many people don't know.